A product team that collects customer feedback, plans features and initiatives, and writes specs in a product management platform may want Claude to work with that data directly. When the platform is Productboard, the Claude marketplace offers a way to do this through the Productboard connector, which links Claude to the feedback, plans and specs held there.